"Set benchmarks for the progress that matters to you" is the final part of AI Fluency for Scientists (beta) on Claude Academy. It notes that new models come out often and that their public scores say little about your own work. It gives a repeatable way to measure whether AI is improving at the tasks you care about, and to decide in advance what you will do when it is. With your own benchmark, you can tell in minutes whether a new model is better at your work.